**Moving user profile creation from my own credential to a service account. Same permissions, right?**

Not quite. On Claude Platform, the role needed to create or manage user profiles (the records you make for each end customer with `POST /v1/user_profiles`) depends on who owns the credential.

| Credential owner | Accepted roles | Where the role is held |
|---|---|---|
| A person | developer, admin, owner, or primary owner | The organization |
| A service account | developer or admin | The organization or the workspace |

The service account can therefore hold the developer role in just the workspace, whereas your own role has to be held in the organization. The access token also needs the `workspace:developer` scope. An Admin API key isn't required.